# Error-message lookup: model-specific 400 texts from the Claude API

A 400 `invalid_request_error` is not retryable, so the message text is the starting point. Each entry below pairs a message with its cause and fix.

**`tool_choice: type "tool" and "any" are not supported for this model.`**
The request forces tool use with `{type: "any"}` or `{type: "tool", name: ...}`. Claude Fable 5.2 and 5.1, Claude Mythos 5.2 and 5.1, Claude Opus 5.6 and 5.5, and Claude Sonnet 5.6 and 5.5 refuse it, on `count_tokens` and Batches as well. Switch to `{type: "auto"}` with a prompt instruction, adding `strict: true` for schema-valid arguments, or use structured outputs.

**`"thinking.type.between_tools" is not supported for this model.`**
The `between_tools` thinking type reached a model other than Claude Sonnet 5.5, the only one that accepts it.

**`output_config.effort 'xhigh' is not supported when thinking is disabled on this model. Use effort 'high' or below, or enable thinking.`**
Claude Sonnet 5.5 received `between_tools` at effort `xhigh`; `max` fails too. The same type also returns a 400 next to `display`, `budget_tokens` or `block_binding`, and on a per-message effort change.

**`'claude-sonnet-5-5' does not support tool types: computer_20251124.`**
This appears on the Claude API and Google Cloud. Declare `{type: "computer_toolset_20260801"}`. Amazon Bedrock still takes the earlier tool for Claude Sonnet 5.5.

**"In order to access this model, your organization or workspace must have data retention enabled."**
For Fable 5/5.1/5.2 and Mythos 5/5.1/5.2, the payload may be flawless. These models need 30-day retention, and zero data retention (ZDR) or any shorter period fails every request. ZDR needs express authorization from Anthropic. Inspect the retention configuration first.